**For a cost estimate: when a conversation changes models, do the replayed thinking blocks count as input tokens?**

They count when the model uses them. On the Claude API, an upgrade from Claude Opus 5 or Claude Fable 5 to Claude Fable 5.1 keeps the older thinking blocks. Claude Fable 5.1 reads them, so they are fed to the model and counted in input tokens.

On a downgrade from Claude Fable 5.1 to Claude Opus 5 or Claude Fable 5, the older model cannot read Claude Fable 5.1's blocks. The API leaves them out of that call and does not bill the dropped tokens. The omission covers that request only: the blocks stay in your `messages` array, and Claude Fable 5.1 reads them again if you return with the history intact.